# Troubleshooting: a request through a Claude Enterprise MCP tunnel fails

**Symptom.** A tool call through an MCP tunnel in Claude Enterprise fails, and you don't know at which point.

**Applies to.** Helm and Docker Compose installs. Research preview tunnels need release 3.0.0 or later.

**Collect logs.** Pull 15 minutes from the tunnel client and from the proxy. On Helm, with the install name `mcp-tunnel`:

```bash
kubectl -n mcp-tunnel logs -l app.kubernetes.io/component=gateway -c tunnel-client --prefix --tail=-1 --since=15m
kubectl -n mcp-tunnel logs -l app.kubernetes.io/component=gateway -c mcp-proxy --prefix --tail=-1 --since=15m
```

On Docker Compose, from the deployment directory:

```bash
docker compose logs --since 15m tunnel-client
docker compose logs --since 15m mcp-proxy
```

**Check 1: tunnel client to Anthropic.** Helm operators confirm that each pod is Ready, a state that requires at least one connection. Docker Compose operators run the `doctor` command given in the troubleshooting case "The tunnel client never connects" and follow the case for whatever it reports, including a pass.

**Check 2: TLS handshake.** The handshake runs between Anthropic and the proxy. A failure appears in the proxy's log as `tls handshake failed` or `refused inner TLS handshake`.

**Check 3: routing to your MCP server.** At this stage the proxy writes one of two things: `request completed` with the status your server returned, or a proxy error. The proxy error cases include `421` and redirects. With a `404`, one possible cause is a wrong path in the connector URL.

Perform the three checks in that order.

**No trace of the request.** If the logs show nothing for it, do the organization, certificate, and route checks under "Adding the connector fails, or no tools appear."